**Q: I corrected our Google Workspace mapping for Claude. The next regular sync will update everyone's email, right?**

It won't. An incremental sync doesn't update existing records after an attribute mapping change, so you need a full re-sync. The same is true after someone's primary email changes. In the Google Admin console, open the app's Auto-provisioning settings, temporarily suspend provisioning, then re-enable it to sync everyone assigned. Alternatively, remove and re-add affected people from the app assignment to force their individual records to re-provision. Monitor the provisioning logs for errors, and confirm that emails match the SAML format before asking people to retry. This applies to Enterprise plans and Console organizations using SCIM provisioning.